Live metrics, metrics history and instance logs for Ultipa can be pulled into Claude with `get_live_metrics`, `get_metrics_history` and `get_instance_logs`. Changing the log level and resetting the admin password are handled by `set_log_level` and `reset_admin_password`. These five monitoring and administrative tools are part of the Ultipa plugin, a Model Context Protocol (MCP) server in the Claude marketplace.